# Who Draws the Video in a Custom Zoom Meeting Window

The partner-built Zoom plugin in the anthropics/knowledge-work-plugins GitHub repository includes a skill for the Zoom Meeting SDK on Windows. That skill describes two fundamentally different ways to build a custom meeting UI. Each one requires Custom UI mode, which is turned on with `ENABLE_CUSTOMIZED_UI_FLAG`. What separates them is whether the SDK or the application renders the video.

The first way is called SDK-rendered and centers on `ICustomizedVideoContainer`. The application supplies a Win32 window, and the SDK creates a child HWND (a window handle) inside it. Video is drawn into that child through D3D11, meaning Direct3D 11, and the application places each video element by calling `SetPos(RECT)`.

Responsibility in this arrangement is divided. The developer creates, sizes and positions the window, decides which participants are visible and where, chooses between an active speaker layout and a gallery layout, adds buttons and a toolbar, and sets the background color with `SetBkColor`. Decoding and rendering the video, the D3D pipeline, frame timing, and quality and resolution scaling all stay with the SDK.

The second way is called self-rendered and pairs `IZoomSDKRenderer` with raw data. Decoding still happens inside the SDK, but the result is handed over as raw YUV420 frames, one stream per participant, each frame made of Y, U and V planes. Frames arrive through `IZoomSDKRendererDelegate::onRawDataFrameReceived(YUVRawDataI420*)` along with width, height and rotation metadata. Drawing them is then the application's job, using an engine of its own such as D3D11, OpenGL, Vulkan or GDI.